**Skipped calls and lost races: two uses of `is_error` in Claude tool batches**

A single response from Claude in the Messages API, on a model such as `claude-opus-5-6`, can hold several `tool_use` blocks. The application decides the execution order, and every block needs a matching `tool_result` in the next user message. When calls in the batch depend on each other, some of those results carry `is_error: true`, for one of two reasons.

The first is a skipped call. An application whose tools have ordering dependencies can run the calls one at a time and stop as soon as one fails. Each call that never ran is still answered:

```json
{
  "type": "tool_result",
  "tool_use_id": "toolu_02",
  "is_error": true,
  "content": "Not executed: the preceding write_file call failed."
}
```

For most tools this approach is one valid option among several. The computer use tool and the browser use tool require it, and each defines the exact text to return for skipped calls.

The second is a lost race. If the application runs the batch concurrently, a call may fail because its prerequisite has not completed. That call did run, so its result carries `is_error: true` together with the natural error message. Claude issues the call again on its next turn.

Prompting can make both cases rarer. Adding "Only batch tool calls that are independent of each other." to the system prompt reduces how often dependent calls appear in the same batch.

Developers who prefer not to hand-write this loop can use the SDK's tool runner, an abstraction that automatically handles the agentic loop, error wrapping, and type safety.